A litigation paralegal at a retail chain opens a new letter from a landlord and recognizes the name: the company already has an open dispute with that landlord. The supervising attorney wants the letter attached to the existing file instead of starting a second one.

The `demand-received` skill in the litigation-legal plugin of Anthropic's claude-for-legal repository triages inbound demand letters and offers a hand-off path for linking a letter to an existing matter. Once the user confirms that path, the skill tells Claude to make two updates:

1. Update the existing matter's `related_matters` field in `_log.yaml`, the portfolio log kept at `~/.claude/plugins/config/claude-for-legal/litigation-legal/matters/_log.yaml`.
2. Append an event to that matter's `history.md`, its per-matter history file.

The landlord's letter is then recorded in both places for the existing matter: the portfolio log and the matter's own history.